**A fresh start without losing the project**

Ben has finished fixing a broken email template and wants Claude Code to help him write tests for an unrelated module. He hesitates to reset anything because he fears losing his project notes.

The command for this moment is:

```
/clear
```

It wipes the conversation and starts fresh. Only the chat history is removed; his `CLAUDE.md` file, which holds project context, and his project files remain available. Clearing whenever you switch tasks is the single most effective lever for both quality and cost in Claude Code.

One warning applies: `/clear` cannot be undone. If Ben might still need something from the template discussion, he should copy it out beforehand. His alternative is `/compact`, which keeps a summary of the conversation instead of wiping everything.